**I'm writing display labels for Access Transparency events. Can Anthropic teams make up new `reason_code` values whenever they like?**

They can't. The `reason_code` enum on these Compliance API Activity Feed events is a closed set of four values, two for views and two for preservation:

| Code | Meaning |
| --- | --- |
| `safety_review` | Viewed as part of a usage-policy or safety investigation |
| `incident_response` | Viewed while investigating an incident affecting your organization |
| `policy_violation_investigation` | Preserved during a Trust and Safety policy-violation investigation |
| `csae_report` | Preserved as evidence for a child safety (CSAE) report |

Four labels are enough today. The set could still grow: if Anthropic introduces a new code, it will update its Access Transparency page.